A developer who maintains her team's tooling has connected Claude Code to the company's chat workspace and wants to read the exact writing instructions the agent follows before she lets it draft anything for colleagues. The file she needs is the slack-messaging skill, part of the partner-built Slack plugin in the anthropics/knowledge-work-plugins repository on GitHub. Its path is:

```
partner-built/slack/skills/slack-messaging/SKILL.md
```

Its front matter describes it as "Guidance for composing well-formatted, effective Slack messages using mrkdwn syntax". Here mrkdwn is Slack's own markup syntax, which differs from standard Markdown. Under the title "Slack Messaging Best Practices", the file covers when to use the skill, a formatting table, common mistakes, message structure, thread versus channel etiquette, and tone and audience. The plugin itself integrates Slack with Cursor IDE and Claude Code.